Some remote MCP (Model Context Protocol) servers need clients to send a particular HTTP header, such as one carrying an API key. A publisher listing such a server in the MCP Registry, which is currently in preview, can instruct MCP clients to send it through the server's `server.json` file. Remote endpoints are declared under `remotes`, and the instruction goes into the entry for the endpoint, in a property called `headers`:

```json
{
  "type": "streamable-http",
  "url": "https://analytics.example.com/mcp",
  "headers": [
    {
      "name": "X-API-Key",
      "description": "API key for authentication",
      "isRequired": true,
      "isSecret": true
    }
  ]
}
```